A high school history teacher wants her strongest readers to answer an extra follow-up question, and her first thought is to tack a sentence onto question three on their copy.

The `k12-lesson-differentiation` skill (anthropics/k12-teacher-skills), which produces below, at and above proficiency versions of a lesson, handles this differently. A tier-only task, such as the Above extension or an Above-only sub-question, is written as its own headed block and never as an edit to shared task text. Question three therefore reads the same on all three worksheets, and her follow-up appears under a separate heading on the Above version.

Other rules in the skill govern the tier-specific parts. Below-tier scaffolds follow rule R4, the Above-tier extension must pass rule R7's quality test, and the asset framing rules in `references/output.md` apply to every student-facing block.